**Choosing which model a Slack channel's sessions use**

Sessions in Claude Tag, both new and already running, take their default model from the nearest level that names one: the channel first, then its workspace, then the organization's Slack defaults. When none does, the product's default model is used and the value reads `null`. A model line like `opus` works as well as a model ID, provided that the organization can use it with Claude Tag and it fits in 128 characters. The field is `model` in the Claude Tag API (beta, Claude Enterprise only).